**Worked example: three pages, one report**

The "Ship Your First Managed Agent" workshop sample in anthropics/cwc-workshops opens with a fictional scenario. At 2am, three pages (on-call alerts) fire inside half an hour: inventory is slow, checkout is slower, and cart is throwing errors. Nobody knows yet whether this is one problem or three. The workshop's postmortem-report skill directs how the agent writes up the answer.

**Input.** An investigator agent has already looked into each page, and the results sit in `/workspace/findings/*.json`. The skill has the agent start from those files and not repeat the investigation. If team memory, the workshop's store of team history, holds postmortem conventions, the agent follows them.

**Grouping.** The agent lists the pages in a table with three columns: page id, service and root cause. Suppose, purely for illustration, that two of the three pages turn out to have the same root cause. The skill's rule then applies: "Pages that share a root cause are one incident; mark the others as symptoms." Those two pages would be reported as a single incident.

**Detail.** Every root cause gets its own treatment, made up of a UTC timeline, the evidence proving it, the explanations that were ruled out, and the fix. In the illustration, two root causes would mean two such treatments.

**Output.** The finished file goes to `/mnt/session/outputs/postmortem.pdf`. A PDF saved anywhere outside `/mnt/session/outputs/` would not reach the user.